The main machine at an auction house is fixed and serving its new certificate. Two more machines were brought in later for the same bidding-records tools, and the developer wonders whether the fix is complete without touching them.

It isn't. On a Docker Compose install of a Claude Enterprise MCP tunnel, the switch to a certificate authority (CA) that setup added is carried out on the first host, and the new certificate must then be copied to every added host. Running setup on an added host is no substitute, since it can add a second CA to the tunnel and replace that host's certificate.

Timing matters for verification too. After an Owner confirms that the CA fingerprint matches, hold the tool call test until each added host has the new server certificate. A research preview tunnel needs release 3.0.0 or later for this procedure.